A trading idea needs exact rules before it can be backtested on market data. One Claude marketplace plugin makes that conversion itself, starting from a written description that covers which asset to trade, on what timeframe, when to enter and exit, and where the stops and targets sit. After parsing the words into rules, it runs the backtest and hands back a report with a grade. That plugin is TextToQuant.